Two tenants placed in two workspaces of the same Google Cloud project are not kept apart by those workspaces: on Claude Models on Google Cloud (Anthropic managed), a role covers all workspaces in the project, including reading, using and managing their resources. Claude Platform on AWS allows finer control, since a policy can grant or deny access to a named workspace. On both platforms, cloud provider IAM is what decides workspace access, a point to understand before separating Files API tenants by workspace.